The Python SDK method `client.beta.agents.create` creates an agent in Claude Managed Agents (beta). An agent is a reusable, versioned configuration that sessions reference by ID. This call supplies the required `name` and `model`, adds a system prompt, and enables the pre-built agent toolset:

```python
agent = client.beta.agents.create(
    name="Coding Assistant",
    model="claude-opus-5-6",
    system="You are a helpful coding agent.",
    tools=[
        {"type": "agent_toolset_20260401"},
    ],
)
```